Half the conversation is gone. A developer reviewing test runs of a car-rental booking agent sees the customer's first message, then a chat bubble holding literal `{"type": "tool_use", ...}` text, and no later replies.

In the Transcripts tab of the claude-api skill's full eval viewer, that points to the trace writer, the part of the eval runner that saves each conversation. When it emits the wrong format, the tab shows missing turns, raw JSON inside a text bubble, or one giant blob. The fix is to correct the trace writer and rebuild the report.

While iterating on the writer, the full builder's trace lint checks the trace files without rendering anything:

```bash
build-report.mjs <flow> --check
```

Here `<flow>` stands for the eval's flow. After the traces are corrected, a normal run of the builder regenerates `report.html`.